A machinist has a shaft that measured oversize and asks where he should even look for the rule it broke. The ncr-writeup skill in Anthropic's Claude for Manufacturing plugin sets a test first: a requirement must be "stated, measurable, and locatable in a document." A habit on the floor that nobody wrote down does not pass.

The skill then names four places a requirement comes from, roughly in order of how often each turns out to be the right one:

1. The customer drawing.
2. An internal specification.
3. A standard clause.
4. A customer purchase-order requirement.

Following that order, the machinist's search starts with the customer drawing. The order is described as rough, so the specification, a standard or the purchase order may still hold the requirement that his nonconformance report needs to cite.